To show Claude's text as it streams from the Messages API over raw HTTP, read the `text` value inside each `delta` whose type is `text_delta`. A payload carrying the word "Hello" for block 0 looks like this:

```json
{"type":"content_block_delta","index":0,"delta":{"type":"text_delta","text":"Hello"}}
```

Block 0 is finished once `{"type":"content_block_stop","index":0}` arrives. The text-bearing event is named `content_block_delta`, and the one that closes a block by its index is `content_block_stop`.